**OAuth connectors and client secrets**

**OAuth (members sign in)** and **OAuth (pre-registered app)** are the two OAuth authentication options for a connector in Claude for Government, and neither of them stores a secret. A connector is the link between Claude and an external service's Model Context Protocol (MCP) server. If that server's sign-in provider requires a client secret, members can't connect to the server.